The operations lead of a research institute has a list of six recurring staff requests about clinical studies, and he wants to know whether Claude can cover them all or only basic lookup.

Claude's ClinicalTrials.gov connector, which links Claude to the NIH/NLM trial registry, provides six primary tools. Each reaches a different dimension of trial data:

- `search_trials` is the primary discovery tool for finding trials.
- `get_trial_details` retrieves one trial's protocol information by its NCT identifier.
- `search_by_sponsor` finds trials funded by a given company or institution.
- `search_investigators` identifies principal investigators and research sites.
- `analyze_endpoints` compares outcome measures across trials.
- `search_by_eligibility` screens for trials by demographic and clinical criteria.

His staff write ordinary prompts, for example "Show me Moderna's active clinical trials and their development phases", once the connector is connected in Claude.